Claude Sonnet 3.7 and the Claude Sonnet 3.5 models reached different lifecycle stages on October 28, 2025. For Claude Sonnet 3.7, Anthropic announced a deprecation. For the Claude Sonnet 3.5 models, Anthropic carried out the retirement itself, which meant that all requests to those models on the Claude Platform returned an error from then on.